Twenty-four tools, all sharing the `schwab-as-` prefix, appear on a Claude marketplace listing for read-only access to Schwab Advisor Center information. By name they fall into three groups: those starting `schwab-as-get-`, like `schwab-as-get-transaction-detail`, those starting `schwab-as-list-`, like `schwab-as-list-alerts`, and a single `schwab-as-diagnostic-ping`. The listing is that of the Schwab Advisor Services connector.